Remove Workspace From Service Account (`DELETE /v1/organizations/service_accounts/{service_account_id}/workspaces/{workspace_id}`) can fail with the error code `sandbox_egress_restricted`, which comes with HTTP status 403. The code appears in the response body as the value of `error.details.error_code`. The endpoint can also return the general HTTP errors of the Claude API, as any method can, so error handling should cover more than this one code.